# Postmortem: a bulk edit of `.text` during an `anthropic` Python SDK 1.x upgrade

**What happened.** A team moving from `anthropic` 0.x to 1.x knew that `.with_raw_response`, the accessor that returns a response object with headers and status alongside the body, had changed. One engineer applied two repository-wide replacements: every `.text` became `.text()`, and every `.parse()` inside an `async def` gained an `await`.

**Fault one: unrelated objects were edited.** The first replacement also rewrote `block.text` on message content blocks. The 1.x change covers only values that come from a `.with_raw_response.` call, whether used directly or handed along through variables, return values and fixtures. A `.text` or `.parse()` on any other object has to stay as it was.

**Fault two: the function keyword was treated as proof.** One `async def` called a sync client, so its raw response was an `APIResponse`, whose `r.parse()` is unchanged from 0.x and takes no `await`. The reliable signals are the client that owns the accessor (`AsyncAnthropic` or another `Async*` platform client) and an `await` on the `.with_raw_response...(...)` call itself.

**Fault three: `.content` was missed.** Sync raw responses break in two places: `r.text` becomes `r.text()` and `r.content` becomes `r.read()`.

**Repair.** The team reverted both replacements and traced each raw response from its origin. Results from async clients, typed `AsyncAPIResponse`, received `await r.parse()`, `await r.json()`, `await r.text()` or `await r.read()`, once per read and never doubled. Lines touching `.headers`, `.status_code`, `.url`, `.request_id`, `.retries_taken`, `.http_response` and `.elapsed` were left alone, since those remain plain attributes on both clients.